**Tired of clicking through the Console to audit our Claude limits. Anything scriptable?** *Ideally a nightly job would pull the numbers and fix any workspace that has drifted from our plan.*

Use the Claude Platform Rate Limits API. It lets a program read your organization's current rate limits, read the current rate limits of your workspaces, and set workspace rate limits, which covers both halves of your nightly job. Keep the scope in mind: reading applies to organization and workspace limits, while setting applies to workspace limits. A workspace limit can't raise the organization's limits, and per-workspace rate limit configuration is not available on Claude Platform on AWS.